### Writing, fetching and watching session events in Python

Working with a Claude Managed Agents session from Python comes down to three jobs, and each has its own method on `client.beta.sessions.events` in the Anthropic SDK.

| Job | Method |
|---|---|
| Post a client event, for example a custom tool result or an approval | `.send(...)` |
| Fetch events when you choose to check, as a poller does | `.list(...)` |
| Receive events live inside a `with` block | `.stream(...)` |

A client that handles custom tools combines two of them: it reads calls from the open stream and answers them with `send`. All three methods take the session's ID.